**Q: I'm reading an agent with the `anthropic_beta_bedrock_agent` data source in Terraform. `model.effort` comes back as a string like "high", right?**

No. In the Anthropic Terraform provider, `anthropic_beta_bedrock_agent` reads a Managed Agents agent on Amazon Bedrock, and its `model.effort` is a nested read-only object, not a String. The setting describes how hard Claude works on each inference call. Its five levels appear as five attributes:

```
model.effort.low
model.effort.medium
model.effort.high
model.effort.xhigh
model.effort.max
```

The provider's documentation lists no fields inside any of the five. `model.effort` itself is always present: when no effort was supplied, it is resolved to the per-model default at save time. The neighboring `model.id`, `model.speed` and `model.inference_geo` attributes are plain strings.